**Q: I'm adding UI to my MCP server and was going to build one big widget that handles search, detail view and editing. Is that a good plan?**

Anthropic's `build-mcp-app` skill, part of the `mcp-server-dev` plugin in the claude-plugins-official repository, advises against it. An MCP app is a standard MCP server that also serves UI resources, meaning interactive widgets rendered inline in the chat. The skill's rule for them is one widget per tool: "One tool → one focused widget → one clear result shape." It tells you to resist the mega-widget that does everything, and its stated reason is that Claude reasons about focused tools far better. For your case, that means splitting the work into several tools, each with its own small, single-purpose widget.